**The cost of keeping an optional primitive in MCP**

Every concept in a protocol carries work: SDK authors build it, someone documents it, and newcomers learn it. A concept also steers design, and session-scoped state in the Model Context Protocol spec draws server authors toward it even where an explicit ID such as a `basket_id` fits the workflow better. Both effects persist when a feature is merely off by default. They are two of the reasons SEP-2567, created 2026-03-11, deletes MCP sessions rather than leaving them opt-in.